**Q: New to this repo. If I want to change settings in the openshell-policy quickstart, or find the code behind them, where should I look?**

Settings for Anthropic's openshell-policy quickstart are in `agentpolicy.yaml`. It covers the review mode, the breaker (which stops a session after repeated rejected proposals, 3 by default), what each profile admits, and the API address that sandboxes reach. A profile is one kind of agent.

The implementation is in `src/agentpolicy/`. There you will find prepare, grow, promote, shrink and stop, along with the environment map, the audit collector, the clients for NVIDIA OpenShell's prover and gateway, and the Claude reviewer. Grow approves proposed rules that still prove inside the signed ceiling, while promote and shrink turn usage into a diff of `policy.yaml`.